Rehearsal season at a community theater exposed a flaw in its line-practice app. Each time an actor asked for a cue or a scene recap, the app sent the entire play to Claude again, so replies felt slow and the bill grew with every question.

Prompt caching addressed this pattern. It arrived in the Claude API as a beta feature on August 14, 2024 and let developers cache prompts and reuse them. The announced gains were latency reduced by up to 80 percent and costs reduced by up to 90 percent. Both figures were upper limits rather than guaranteed results.

The play's text was identical across requests, which made it the content to cache and reuse while the actors' questions changed. Prompt caching became available in the Claude API without a beta header on December 17, 2024.